**A loop with no request ceiling and only one exit**

Nothing in a bare `while True:` tool loop limits how many Claude API requests a single question triggers, and its only exit treats a response that ended on `max_tokens` like a finished answer. Both points need fixing before an agent with thinking goes live: cap the requests per turn, and add handling for stop reasons other than `tool_use`. A turn here means every request between the user's question and Claude's final reply. There is also a ready-made route on Claude Platform, the tool runner, which performs this same loop for the developer.